The video-sdk skill of the Zoom Plugin for Claude includes a licensing reference with a short "What to Ask" checklist for Zoom Video SDK licensing or feature-availability problems. It lists three questions. The first is whether the account is enabled for Video SDK. The second asks which plan or entitlements the account has enabled. The third asks whether the developer is using UI Toolkit features that require paid add-ons. The plugin is partner-built and lives in Anthropic's knowledge-work-plugins repository.